**Comparison: getting answers and taking action with the Intuit QuickBooks Plugin for Claude**

The plugin's listing on claude.com says that QuickBooks turns business financial data into insights "and now takes action on it, too." Its capabilities can be sorted along that line.

| Area | Getting answers | Taking action |
|---|---|---|
| Customers and sales | Sales broken down by customer or product; who owes the business money | Adding customers and products; generating and sending payment links and reminders |
| Payroll | Fast read-only answers; looking up payroll details | Adding an employee; setting base pay |
| QuickBooks Capital | Read-only answers; checking loans and peer lending benchmarks | None named on the listing |

**On the answer side**, users ask in plain language for a profit and loss report, balance sheet, cash flow, trial balance, general ledger, or aging of Accounts Receivable (A/R) and Accounts Payable (A/P). The sales breakdown is meant to show what is driving revenue, and results can be benchmarked against similar businesses in the same industry and region. The plugin also analyzes profitability, cash flow and the health of the balance sheet, and shows the bills that are coming due.

**On the action side**, the listing attaches a condition to payment links and reminders: the user always sees a clear preview and gives confirmation before anything goes out.